A comic-book publisher's script-polishing tool builds its main Python Claude client from a saved profile that also supplies a base URL and headers. For freelance projects it derives a second client with a separate key, and the developer wonders what carries over.

```python
freelance = client.with_options(api_key=other_key)
```

In the `anthropic` SDK v2, `copy()` and `with_options()` replace the client's credential with the one passed, whichever kind either is. The base URL and headers that came from the old credential's config or profile leave with it, and those of the new credential apply. A base URL that the developer passed directly stays, so an address that must survive the swap should be passed directly.

The TypeScript `@anthropic-ai/sdk` v1 replaces credentials too. There, `client.withOptions({ authToken })` is enough, and the `apiKey: null` that used to accompany it is no longer needed.